**Showing build status inside the coding tool**

Grace keeps a second window open only to watch her build status, and she would prefer to see it inside Claude Code. Half her team uses the terminal, and the others use the Desktop app or VS Code.

A Claude Code mod (a plugin with hooks) can draw at a render site, which is an extension point in Claude Code's interface. Each site is a value of `e.component` in a `ui.render` hook, so the hook checks that value to learn which place is being drawn:

```js
if (e.component === 'AbovePrompt') {
  // build the tree for this site
}
```

The apps that render a site differ, so Grace picks with her team in mind. `AbovePrompt` renders on Terminal, Desktop, and VS Code, while `TurnDuration` is Terminal only and `Backdrop` is Desktop only. To see a site's `e.props`, she searches the type declarations for its name and a colon, such as `AbovePrompt:`.